**We're planning a Claude Tag rollout in Slack. What kinds of tools can be hooked up to it?**

Claude Tag groups its connections, the tools an admin links for a channel, into six categories. These are example tools for each and the work each category adds:

- **Knowledge and docs** (Google Drive, Notion, Confluence): finding answers in your docs.
- **Issue tracking** (Linear, Jira, Asana): turning threads into tickets and tracking projects.
- **Data warehouse** (BigQuery, Snowflake): answering data questions with charts.
- **Go-to-market** (Salesforce, HubSpot, Gong): pulling deal and account state.
- **Monitoring** (Datadog, Sentry, PagerDuty): watching monitors and alerts.
- **Code** (GitHub): fixing bugs, opening pull requests and following CI.

To check what a given channel already has, ask `@Claude what can you access from this channel?` there.